**Worked example: a morning with Claude Code 2.1.337 in VS Code and the terminal**

Priya has updated to Claude Code 2.1.337, released December 4, 2026, and uses both the VS Code extension and the terminal.

Her first task arrives as a link that begins with `vscode://anthropic.claude-code/open` and carries a prompt of about 6,000 characters. The extension accepts it, because this version changed those links to take prompts over 5,000 characters again.

Claude proposes an edit, and the extension shows it as a diff. The Accept and Reject icons appear at once beside the Claude tab. Priya saves the diff out of habit, without clicking in it first, and the edit is accepted. Both behaviors came with 2.1.337. Since saving a proposed diff accepted the edit, she reads the next diff fully before saving, and uses the Reject icon for a change she does not want.

Next she installs a plugin from the extension. Suppose it has three options: one required with no default, one required with a default, and one optional. The extension asks only for the first, since installs in this version asked only for required options that have no default. No restart banner follows when she saves.

A colleague then sends her the repository address of a second plugin. She switches to Claude Code in the terminal and pastes the `https://` address after `/plugin install`. Version 2.1.337 added `/plugin install <git address>` in the terminal for `git@`, `https://` and `owner/repo` addresses, and the plugin is usable right away.